A CFO at a company that pays employees partly in stock is blocking out his calendar and needs to know which day he sits down with the month's draft numbers, and what will be ready. Under the checklist in the close-management skill of Anthropic's finance plugin, that is Close Day 4 (T+4), the fourth business day after month-end.

On T+4 the team posts tax provision entries for income tax, sales tax and property tax, and completes the equity roll-forward, covering stock compensation and treasury stock. All journal entries are finalized, which the skill calls the soft close. Draft financial statements are generated: the P&L, balance sheet and cash flow statement. The team performs detailed flux (variance) analysis and prepares variance explanations. Management review of the financial statements and key metrics also falls on this day, and any adjustments from his review are posted on T+5.